**I'm fetching a session thread's events in the Claude API beta and only looking for `agent.tool_result`. That covers built-in tool results, right?**

No, that check can miss some of them. The result of a built-in tool call can arrive as either a `user.tool_result` event or an `agent.tool_result` event, so your client should handle both types.

The operation that lists a thread's events in the Claude API beta reference is List Session Thread Events:

```
GET /anthropic/v1/sessions/{session_id}/threads/{thread_id}/events
```

It takes the session's identifier and the thread's identifier in the path. As you go through the listed events, treat `user.tool_result` and `agent.tool_result` alike as possible carriers of a built-in tool call's result.